The baseline in a measured latency search on a Claude API workload is the current setup, and it is the reference point for single changes. After model, effort and thinking have been swept together, each remaining lever in the plan (a lever being any change that might cut the wait) gets one measurement against the baseline. It is not compared with the pile of changes already kept. Holding the reference fixed means the order of testing does not decide whether a lever passes or fails.